Luis is building an internal dashboard that lets his bank's platform team switch Plugin versions in their Claude Enterprise organization. Right now every failure shows up as "request failed", and he wants messages that tell the causes apart.

The Update Plugin endpoint of the Plugins API, `POST /v1/organizations/plugins/{plugin_id}`, gives a specific code in `error.details.error_code` of the response body. Three codes come with HTTP 400: `cmek_key_disabled`, `cmek_key_network_blocked` and `scan_failed`. One comes with HTTP 403: `sandbox_egress_restricted`. Two come with HTTP 409: `scan_pending` and `skill_name_taken`.

Because several codes share a status, Luis should branch on `error.details.error_code` rather than on the status alone. He also needs a fallback branch, since the endpoint can return the general HTTP errors as well.